A design agency owner on a Claude Team plan keeps a shared note of house rules, and everyone pastes it at the top of each new conversation. People forget, and the copies drift apart. Organization instructions replace that habit. They are custom instructions that an Owner or Primary Owner on a Team or Enterprise plan writes once, and Claude follows them for everyone in the organization in chat, Claude Cowork, and Claude Code. The owner enters the rules in the Organization instructions section and clicks "Save changes." Coverage has a limit: organization instructions don't apply in Claude for Excel, Claude for PowerPoint, Claude for Word, or Claude for Outlook. A designer building a client deck in Claude for PowerPoint won't get the house rules from this setting.